**Worked example: from a folder of receipts to an Excel workbook in Claude Cowork**

Dana, who has a Pro plan, returns from a month of travel with a pile of receipt files that have inconsistent names. She uses Claude Cowork, the mode of Claude on paid plans that carries out multi-step tasks, in the Claude Desktop app.

**Step 1: Tidy the files.** Dana drops every receipt into one folder and connects that folder, since Cowork reads and writes only in connected folders. She asks Claude to rename the files with a YYYY-MM-DD pattern. Batch renaming is a standard Cowork job, as is sorting hundreds of files into categorized folders. She looks over Claude's plan before letting it go ahead.

**Step 2: Build the report.** Her request reads: "Create a formatted expense report from these receipts as an Excel file, with one tab for line items and one for totals." Cowork can produce Excel files with multiple tabs, conditional formatting, and working VLOOKUP formulas, which spares her a CSV that would need fixing afterward.

**Step 3: Examine the numbers.** Dana asks Claude to flag outliers, cross-tabulate spending by city and category, and chart the totals by week. Outlier detection, cross-tabulation, and time-series analysis are among the statistical analyses Cowork runs on data files. It also generates charts and can clean, transform, and process a dataset.

**Step 4: Find the output.** The workbook is not in the folder where Dana expected it. Two checks apply whenever Cowork files go missing: confirm that Claude was granted the appropriate file access permissions, and review the output location Claude specified when it completed the task.